**Sanity connector (Claude marketplace)**

The Sanity connector is a listing in the Claude marketplace with the tagline "Create, query, and manage structured content in Sanity." Its listing says that users can do all three of those things with their Sanity content directly from Claude. The page carries an "Add to Claude" link that opens in a new tab, and it names the connector's tools, including `query_documents`, `create_documents_from_json` and `publish_documents`.